# Engineering memo: adopting the Claude tool runner across our services

**To:** backend, web and integrations teams

**Proposal.** Each team currently maintains its own agentic loop against the Claude API: send a request, look at `stop_reason`, execute whatever tools Claude asked for, add the results to the history, and go around again. The SDK's tool runner performs that cycle. A team defines every tool as a function, gives the runner the list, and picks up the final message when the loop ends.

**What we stop maintaining.** In Python terms, the `while response.stop_reason == "tool_use"` block disappears along with three chores inside it:

- wrapping tool calls in `try/except` to report errors,
- constructing `tool_result` blocks (the blocks that return a tool's output to Claude),
- appending turns to the `messages` list.

The SDK covers error wrapping, result formatting and conversation management internally.

**Evidence.** A two-tool Python calendar agent on `claude-opus-5-6` serves as the benchmark, with the prompt "Check what I have on Monday, March 30, 2026, then schedule a one-hour planning session that day that avoids any conflicts." The runner version's output is identical to the hand-written multi-tool loop's, with about half as many lines.

**Entry points.** The runner lives on the beta messages client in all six languages, and the casing varies:

| Team language | Call |
|---|---|
| PHP | `$client->beta->messages->toolRunner()` |
| Java | `client.beta().messages().toolRunner()` |
| C# | `client.Beta.Messages.ToolRunner()` |
| Go | `client.Beta.Messages.NewToolRunner()` |
| TypeScript | `client.beta.messages.toolRunner()` |
| Python | `client.beta.messages.tool_runner()` |

Go is the only one with a `New` prefix, and Python is the only one in snake case.